Some prompt cache invalidation on the Claude API happens on the server, out of reach of the usual debugging tools. A developer sees the whole conversation written to cache again and again, compares logged request bodies, consults cache diagnostics where the platform offers it, and finds no location for the break. If thinking is turned on, the model is the thing to check. On a Claude model that strips thinking blocks from prior turns, that stripping is what triggers these full-conversation writes.